**State handles on the wire in MCP**

A state handle, the identifier that a stateful tool returns so later calls can refer to server-side state, is not a concept in the Model Context Protocol (MCP) itself. In specification version 2026-07-28, the protocol sees the handle as an ordinary string inside a tool result, and afterward as an ordinary argument in subsequent tool calls. What the specification says about handles is non-normative guidance for people designing tools rather than a protocol requirement.